An IT administrator at a building materials distributor is asked to roll out Anthropic's sales plugin, from the knowledge-work-plugins repository. The head of sales wants reps to read deal records through Claude but keep making edits themselves. The place to arrange this is connector permissions. A connector links the plugin to an outside tool such as the CRM (customer records system), and each connector can allow, ask or block each of its tools. The plugin's README says the skills never go beyond those settings.

The administrator can therefore block the CRM connector's write tools, the ones that change records, and allow the rest. Blocking does not stop the work. If a write tool is blocked, the skill keeps working and hands the person a checklist to apply by hand.